**Specification: a script that fills in the options table**

If you automate the write-up of a measured latency search on a Claude API workload (many changes compared on an eval), a small Python helper can keep the options table and the diff tags consistent. A lever is any change the search looked at. A pass is one interleaved run of several setups over the same tasks, and it always includes the baseline, the current setup.

**Requirement 1: layout.** Emit one row for each lever looked at, under this header:

```python
HEADER = "Option | What it moves | Status | Result: seconds, quality, cost | Note"
```

**Requirement 2: the result cell.** Lead with the ratio to the baseline and the interval around it, then give quality, then cost per task. The denominator has to be the baseline from the pass that measured the lever, so store measurements keyed by pass and never divide by one global baseline figure.

**Requirement 3: the note cell.** Record the route by which the lever was measured and, when the change is a trade, what it gives up.

**Requirement 4: tags.** Compute the tag on each diff from the status instead of entering it by hand:

```python
def diff_tag(status, met_eval):
    if status == "not tried":
        return "proposed"
    # kept, dropped, can't tell
    return "measured" if met_eval else "quality not checked"
```

**Acceptance cases.**

| Status | Met the eval | Expected tag |
|---|---|---|
| kept | no | quality not checked |
| can't tell | no | quality not checked |
| dropped | yes | measured |
| not tried | no | proposed |